**How would an EFS decline actually show up?**

*C# here. `Programs.Efs` is `null` on a few user profiles, and my manager wants to email those customers that Anthropic turned them down. Is that a safe reading?*

Hold the emails. A `null` Enterprise Frontier Safeguards (EFS) status doesn't tell you whether Anthropic declined the user profile. The field, `programs.efs` in the API and `Programs.Efs` in the C# and Go SDKs, is `null` when your organization isn't set up for programs or when the customer hasn't been marked as eligible.

For a user profile that carries an eligibility mark, a decline normally appears as `rejected`. Look for that value, and treat `null` as a reason to check your organization's setup and the customer's mark.